**Q: We set `inference_geo` through `CLAUDE_CODE_EXTRA_BODY`. Do Claude Code's side requests, like status summaries and `--bg` names, send it too?**

Yes, starting with Claude Code 2.1.354 (December 21, 2026). That release changed status summaries and `--bg` names to send an `inference_geo` value that you set in the `CLAUDE_CODE_EXTRA_BODY` environment variable. One detail affects which model does the work. If the small model, the one set by `ANTHROPIC_DEFAULT_HAIKU_MODEL`, is Haiku 4.5, these requests use the session's model instead. So with `inference_geo` set and Haiku 4.5 as your small model, expect the summaries and names to come from the model that the session itself is running.